**How many operations does the Reports V2 (CX Analytics) group of the Zoom Contact Center API have, and can any of them write data?**

It has 11 operations, and every one is a GET. That count comes from the Contact Center endpoint inventory in the partner-built Zoom plugin for Claude (repository `anthropics/knowledge-work-plugins`), where the tag is spelled "Reports V2(CX Analytics)". A tag is the label that groups related operations.

The 11 operations fall into three groups. Eight are historical dataset endpoints under `/contact_center/analytics/dataset/historical/`. Two are historical log endpoints under `/contact_center/analytics/log/historical/`. The last one lists operation logs at `/contact_center/reports/operation_logs`. The tag has no POST, PATCH or DELETE operation.